A developer at an asset manager is reading through the instructions before his team generates a long stock report. His worry is that a model nearing the end of its output allowance might start trimming the later chapters, and he wants to see what Claude is told about that.

Task 5 (Report Assembly) of the initiating-coverage skill, in the equity-research plugin of Anthropic's financial-services GitHub repository, addresses it directly. It tells Claude: "Use whatever tokens are needed to deliver a complete, professional report." It adds: "If running low on tokens, that's expected and acceptable for this task. Keep going."

The reason lies in what the workflow calls the most common mistake, taking shortcuts because of length. It says many reports fail by using placeholders such as "details would be included here", and it forbids skipping sections to conserve tokens.